Someone at a bakery wholesaler added Claude to `#delivery-routes` in Slack and picked how it should reply. Nothing else was configured. The developer assumes that this choice locked in the channel's identifier for good.

It didn't. In the Claude Tag API (beta, Claude Enterprise organizations only), setting a channel up again in claude.ai while read-only mode is off can replace its record and change its `slch_` ID. Replacement needs two conditions. The channel was set up with no settings, for example by Claude's first use, by adding Claude in Slack, or by a request with no settings. And nobody has since stored a setting on it or attached a Claude Tag Bundle.

A reply mode chosen in Slack doesn't count as stored, even when a read returns it, and neither does a code channel's starting model. So `#delivery-routes` can still be replaced until a setting is stored or a Bundle attached.